Credentials for an agent's MCP servers may sit in more than one vault, for example one vault for a GitHub server and another for a Slack server. A Claude Managed Agents session is not limited to one: in the Go SDK (beta), all the needed vault IDs go into a string slice at session creation. That slice is the `VaultIDs` field of `anthropic.BetaSessionNewParams`, and a single vault is written as a slice with one element.

```go
params := anthropic.BetaSessionNewParams{
    Agent:         anthropic.BetaSessionNewParamsAgentUnion{OfString: anthropic.String(agent.ID)},
    EnvironmentID: environment.ID,
    VaultIDs:      []string{githubVault.ID, slackVault.ID},
}
session, err := client.Beta.Sessions.New(ctx, params)
```